The Qodo Skills plugin, which connects Claude Code to the Qodo platform, includes two core skills. The first is `get-qodo-rules`, which fetches a team's coding standards from the Qodo API. The second is `qodo-pr-resolver`, which pulls Qodo review comments from open pull requests so that the user can fix the issues they raise.